**We pinned an older version of Claude's text editor tool a while back. Is there a reason to look at `text_editor_20250728`?**

There are two reasons. Anthropic released `text_editor_20250728` on July 28, 2025 as an updated text editor tool, and it fixed some issues from the previous versions. It also added a parameter named `max_characters`, which let you control the truncation length when viewing large files, meaning how much of a big file is shown before it is cut off. The parameter is optional, so you can adopt the newer version for its fixes and set `max_characters` only if you want to choose the truncation length yourself.